Deleting is what removes a session transcript in Claude Managed Agents (beta). Up to that moment the transcript persists, since sessions are stateful resources. On data retention, the feature's classification is "not eligible" for zero data retention (ZDR). A single case falls outside that classification, namely Managed Agents that are self-hosted and covered by Legacy ZDR.